Olu, the controller of a hospitality group, had a good first forecasting session with Claude. He gave the Claude desktop app access to a folder holding his model and planning files, and he got useful scenarios back. Now he realizes he will repeat the exercise every month, and he does not want the pieces of that work drifting apart between rounds.

For a monthly re-forecast, he should create a project from that working folder, the folder on his machine that Claude reads from and writes results back to. Making a project out of it keeps three things attached: the forecast model, Claude's memory, and the scheduled runs that refresh the forecast automatically. The order is simple. Olu gathers the files in one folder, gives Claude access to it in the desktop app, and then creates the project from that folder.